**Q: My MCP tool just returns a list, so I was going to make the output schema a bare array. Any reason to add a wrapper?**

There is a compatibility reason. Model Context Protocol (MCP) clients on protocol version 2025-11-25 or earlier accept only an object at the top level of a tool's output schema, so a top-level array won't suit them. Put the list under a named property instead. The Ruby MCP SDK weather example does this in `get_alerts`, where the array lives under `alerts` (item fields omitted here):

```ruby
output_schema(
  properties: {
    alerts: { type: "array", description: "Active alerts, empty if there are none" }
  },
  required: ["alerts"]
)
```

The returned data follows the same shape: the tool passes `structured_content: { alerts: alerts }` to `MCP::Tool::Response.new`, not the array alone.